`claude --desktop` is a command-line option added in Claude Code 2.1.285. On its own, it opens the Claude desktop app on the current directory. Combined with `--continue` or `--resume <id>`, it opens the desktop app on a session instead.

```bash
claude --desktop
claude --desktop --continue
claude --desktop --resume <id>
```